Aisha, a site reliability engineer, knows that everyone who uses her team's Anthropic-hosted cloud environment can read its variables, so she kept the monitoring server's token out of them. Her workaround was to store the token as a network secret on the environment and expect it to ride along with the usage data that Claude Code sends out.

That plan can't work. Claude Code's own telemetry export is one of the requests that never get the secret, so a network secret on a cloud environment can't authenticate the OpenTelemetry export to a collector, the server that receives the data.

Because her collector requires a credential, Aisha configures the whole export in the `env` block of her organization's server-managed settings: `CLAUDE_CODE_ENABLE_TELEMETRY`, the exporter and endpoint variables, and the token in `OTEL_EXPORTER_OTLP_HEADERS`. That route doesn't configure Claude Tag sessions.